The model training skill is one of 8 specialized skills in Hugging Face Skills, a plugin in the Claude plugin marketplace. Its listing names four training methods under this skill: SFT, DPO, GRPO, and Reward Modeling. SFT also appears in one of the listing's example prompts, "Train a model on my dataset using SFT", which shows how a method is requested in natural language.